**Empty thinking blocks from Claude Haiku 5.5: is this a bug?**

*Our UI shows the model's reasoning summary. On Claude Haiku 4.5 it worked, but on 5.5 the `thinking` field is blank.*

That is the default and not a bug. Unless you ask otherwise, every thinking block from Claude Haiku 5.5 arrives with an empty `thinking` field and carries only a `signature`. To get summarized thinking like you had on Claude Haiku 4.5, add `"display": "summarized"` to the `thinking` setting:

```json
{
  "model": "claude-haiku-5-5",
  "max_tokens": 16000,
  "thinking": { "type": "adaptive", "display": "summarized" },
  "messages": [{ "role": "user", "content": "..." }]
}
```

With this request, the thinking blocks contain summary text that your UI can show.